A legal operations manager named Tomás is evaluating a contracts tool. His first question is which of the company's existing systems it can reach, since agreements, signatures and deal conversations all live in different places.

The Commercial Counsel plugin (`commercial-legal`) in Anthropic's claude-for-legal repository ships with four connectors, which are links to outside services. They are configured in the file `.mcp.json`:

- **Ironclad** handles contract lifecycle management.
- **DocuSign** covers signature status and envelope tracking.
- **Slack** lets the plugin search messages, read channels and find discussions.
- **Google Drive** lets it search, read and fetch documents.

The README labels Slack and Google Drive as the "general bucket." Tomás can open `.mcp.json` in the `commercial-legal/` directory to see how the four connectors are configured and compare them with the systems his team already uses.